**Why did my tool runner stop on `pause_turn`?**

*I thought the tool runner in the Anthropic Python SDK always continues a paused turn. Mine ended with `stop_reason` set to `pause_turn`. Is this a bug?*

Check whether your client has `BetaAutoResumeMiddleware`, the SDK's middleware for resuming a turn automatically. The general rule for `client.beta.messages.tool_runner()` is what you remember: on `pause_turn` it sends the turn back unchanged so that the server can resume it.

The middleware adds an exception. When `BetaAutoResumeMiddleware` is on the client, the runner also stops at a `pause_turn` that reached the middleware's limits. With that setup, the last message you get from the runner can be a paused turn, so read its `stop_reason` before treating it as a finished answer.